**How do I know I've fetched the last page of spend limits?**

*Raw HTTP against the Claude Enterprise admin endpoints. Should I stop when a page looks short?*

Stop when `next_page` is `null`, which is the end marker. Two Spend Limits API endpoints are paginated:

```text
GET /v1/organizations/spend_limits/effective
GET /v1/organizations/spend_limit_increase_requests
```

A request returns up to `limit` rows plus a `next_page` value. That value is an opaque cursor, so send it back unchanged as the `page` parameter of the next request, with no parsing or editing. Keep your filters the same throughout the sequence, since a cursor is bound to the filters that issued it. The SDKs and the `ant` CLI fetch further pages for you.